**Printing just the text, status and cost of a Python Agent SDK query**

To show a person only the agent's words plus a status line, filter the messages that the Python Claude Agent SDK yields from `client.receive_response()` on a `ClaudeSDKClient`. The status (for example `success`) and the cost are the `subtype` and `total_cost_usd` fields of a `ResultMessage`, and the cost needs a `None` check before it is formatted. The words are the `text` of each `TextBlock` in the `content` of an `AssistantMessage`.

```python
from claude_agent_sdk import AssistantMessage, ResultMessage, TextBlock

async for message in client.receive_response():
    if isinstance(message, ResultMessage):
        if message.total_cost_usd is not None:
            cost = f"${message.total_cost_usd:.4f}"
        else:
            cost = "N/A"
        print(f"[done: {message.subtype}, cost: {cost}]")
    elif isinstance(message, AssistantMessage):
        for block in message.content:
            if isinstance(block, TextBlock):
                print(block.text)
```